**Where server details and package details go**

An author describing a Model Context Protocol (MCP) server supplies two layers of information. Details of the server itself (`name`, `title`, `description`, `version`, plus the `$schema` URL) sit at the top level. Details of each package (`registryType`, `identifier`, `version` and a `transport` such as `{"type": "stdio"}`) sit in entries of a `packages` array. This is the shape used by the example `server.json` files of the MCP Registry, currently in preview.

```json
{
  "$schema": "https://static.modelcontextprotocol.io/schemas/2025-12-11/server.schema.json",
  "name": "io.github.username/azure-devops-mcp",
  "title": "Azure DevOps",
  "description": "Manage Azure DevOps work items and pipelines",
  "version": "1.0.0",
  "packages": [
    {
      "registryType": "nuget",
      "identifier": "Username.AzureDevOpsMcp",
      "version": "1.0.0",
      "transport": { "type": "stdio" }
    }
  ]
}
```